The Porkbun MCP server goes beyond domain registration and DNS. Through it, an AI assistant can provision and deploy Secure Static Hosting, which is Porkbun's static hosting offering, and can subscribe to signed webhooks. The server is Porkbun's official one, built on the Porkbun v3 API and listed as a plugin in the Claude marketplace.